A team behind a recipe and grocery app has pasted the same block of plumbing into four services. Each copy calls the Claude API, inspects `stop_reason`, executes whatever tools Claude requested, adds the results to the history, and goes around again. The copies have started to drift apart.

That cycle is called the agentic loop, and the tool runner, a beta abstraction in the Claude SDKs, performs it for you. Three jobs remain: write each tool as a function, hand over the list, and collect the final message when the loop ends. In the Anthropic Python SDK:

```python
from anthropic import beta_tool

@beta_tool
def find_recipe(ingredient: str) -> str:
    """Find a recipe that uses an ingredient."""
    return json.dumps({"recipe": f"{ingredient} soup"})

final_message = client.beta.messages.tool_runner(
    model="claude-opus-5-6",
    max_tokens=1024,
    tools=[find_recipe],
    messages=[{"role": "user", "content": "What can I cook with leeks?"}],
).until_done()
```

Here `client` is an `anthropic.Anthropic()` instance.